Preparing an Azure Kubernetes Service cluster so its pods can reach the Claude API through Microsoft Entra begins with two cluster features: the OIDC issuer and workload identity. Turning on workload identity brings the `azure-workload-identity` mutating webhook with it, so a manual webhook deployment applies only to clusters outside AKS. Afterward, `az aks show` with `--query oidcIssuerProfile.issuerUrl -o tsv` returns the issuer URL. Both Entra Workload Identity features are switched on by one `az aks update` command:

```bash
az aks update --resource-group <RESOURCE_GROUP> --name <CLUSTER_NAME> \
  --enable-oidc-issuer --enable-workload-identity
```